**SSH and WSL Code sessions in a Claude Desktop on 3P export**

An export from Claude Desktop on third-party (3P) doesn't move Code sessions on an SSH host or in Windows Subsystem for Linux (WSL) to a new device. The export's zip file can still hold copies of their conversations. If the import brings such a copy, it is a session on the new device, and it isn't connected to the host or to WSL.